**For my PR to the Anthropic Rust SDK, I just append a line to the existing changelog file, yes?**

No, the entry goes in a file of its own. The contributing guide of the Anthropic SDK for Rust (anthropics/anthropic-sdk-rust) asks for a changelog entry in the form of a new file inside the `.changelog/` directory. Its example is a file named `.changelog/close-socket.md` that holds a line like this one:

```
fix(client): close the socket on timeout
```

Both the file name and the line are offered as examples, so your pull request would add its own new file with a line describing your change.